**Planning a fire-and-forget overnight agent with the `auto` policy. Any catch?**

*The idea: Rust binary starts a Claude Managed Agents session, exits, and I check results in the morning. The toolset uses this default config:*

```rust
BetaManagedAgentsAgentToolsetDefaultConfigParams::new()
    .permission_policy(BetaManagedAgentsPermissionPolicy::auto())
```

There is one. The `auto` permission policy doesn't guarantee unattended execution: a tool call can pause and wait for your approval. The answer has to come from the loop in your application that streams the session's events, so a program that exits has nothing left to respond with. Keep that loop running and give it an approval function that asks a person or applies your own rule. When nobody is watching the run, have it deny, and never write it to allow every paused call.